**We wait ages for insurers to answer claims disputes, and then we get a form letter. Is it true that Curative says it replies in under half an hour?**

Yes, for disputes sent by email or fax. In Anthropic's November 10, 2026 article, Curative CEO Fred Turner said: "Claims dispute responses used to take about 90 days and now take under 30 minutes by email or fax." The health insurer does this with human-agent teams.

Turner also drew a contrast in content. Most payers, he said, use a set of mail-merged templates that usually don't explain what is going on. He said providers now get a customized letter from Curative that explains the specifics of the individual claim, what's happening, and why.